Removing all skills and the multiagent orchestration setup from a Claude Managed Agents agent can be done in one request body:

```json
{"skills": [], "multiagent": null}
```

For the skill list, null works as well as the empty array. When a real value is sent instead, it overwrites the stored one completely, so a new skill list must include every skill that the agent should keep. These are the `skills` and `multiagent` fields of the beta Update Agent endpoint, `POST /v1/agents/{agent_id}`.